**How fast can I call the endpoint that sets plugin installation settings? I figured each endpoint and each key gets its own allowance.**

The limit is 60 requests per minute, counted per organization, and it isn't private to this endpoint. Set Plugin Installation Setting (`POST /v1/organizations/plugins/{plugin_id}/installation_settings/{target}`) shares that allowance with all Plugins API requests that create, change, or delete something. Suppose other tooling in your Claude Enterprise organization makes 20 such requests in a minute; that leaves 40 for installation-setting writes. Budget bulk updates against the organization's combined write traffic on the Plugins API, and send the writes for any single Plugin one at a time.